**If I load custom tools from files, do I lose the inline toolset entry?** *And is it strictly one JSON file per tool?*

Inline entries and file references share the `tools` list in an `ant apply` agent file:

```yaml
tools:
  - type: agent_toolset_20260401
  - ./tools/*.json
```

Each file is YAML or JSON and holds either one tool or a list of tools. This is `agents/tools/get_ci_status.json`:

```json
{
  "type": "custom",
  "name": "get_ci_status",
  "description": "Get the CI status of a pull request",
  "input_schema": {
    "type": "object",
    "properties": {
      "pull_request": {
        "type": "integer",
        "description": "Pull request number"
      }
    },
    "required": ["pull_request"]
  }
}
```

Location matters. Files directly in `agents/` are read as agents, and `ant apply` refuses to insert a file that it would also read as an agent. A subdirectory such as `agents/tools/` avoids the conflict.